**I'm writing a parser for responses where Claude used its built-in web search tool. What kinds of blocks should it handle?**

Plan for five types, as listed in the Claude Academy course "Claude with Google Cloud's Vertex AI". A block is one typed piece of the response.

- `TextBlock` holds Claude's explanation of what it is doing.
- `ServerToolUseBlock` shows the exact search query Claude used.
- `WebSearchToolResultBlock` contains the search results.
- `WebSearchResultBlock` is an individual search result with a title and URL.
- `CitationsWebSearchResultLocation` gives specific text citations that support Claude's statements.

A parser that reads only the text blocks would miss the query, the results and the citations.